Engineers at a drone-inspection company use Claude in several ways: a reporting app calls the API, people try prompts in the playground, and some code with Claude Code. All of it lands in the workspace that came with the organization, and the CTO plans to bound everything with one monthly cap there.

That cap has gaps. On Claude Platform, a spend limit on the default workspace might not count or stop these kinds of usage in it:

- Claude Console usage, such as playground
- Claude Managed Agents sessions
- Claude Code or Claude Desktop usage when a member signs in with a Claude Console account and uses the default workspace

The organization's spend limit does apply to all of this usage. For a boundary that includes playground experiments, agent sessions, and signed-in coding, the CTO should rely on the organization-level limit and not treat the default workspace's cap as complete.